A beekeeping supply shop runs an advice assistant that tags its answers with home-made markers such as "[leaflet 3]", and the markers often point to the wrong leaflet. The developer proposes a replacement in a short design note with rows for purpose, availability and data handling.

The fitting feature on Claude Platform is search results. The app sends its own text as `search_result` content blocks, each with a `source`, a `title` and text `content`. In the Messages API, with `citations.enabled` set to `true`, citations come back carrying that source and title.

The data handling row has two entries. Search results are eligible for zero data retention, with restrictions that apply to Covered Models. They are also eligible for HIPAA readiness. The Covered Models restriction belongs to the zero data retention entry. The applicable endpoint for this status is `/v1/messages` with a `search_results` source.